Turning off thinking on the Claude Messages API changes how a response begins. Claude goes straight to its answer or to its first tool call, and the response carries no reasoning blocks. The effort setting keeps working in this mode: it applies to the text that Claude writes and to the tool calls that it makes. Models with this option include Claude Sonnet 5.5 and Claude Haiku 5.5.